**A vendor's install script failed to download inside a Claude Tag session, yet `pip` works fine. Why the difference, and what's the fix?**

Claude Tag sessions run in a sandbox with an egress boundary, which limits the outside hosts the sandbox can reach. Package managers such as `apt`, `pip`, `npm`, and `dotnet` get through to their default registries, while downloads from other hosts can be blocked. That is the likely cause of your failure.

Where you have the choice, install project dependencies with the standard package manager and its default registry, rather than with a vendor script or a third-party package source. If you need the other host, ask an Owner or a Claude Tag admin to allow it by adding a domain entry on a bundle.